The server-side `fallbacks` parameter (beta) tells the Claude API what to do after a policy decline: run the identical request again on the named fallback model, within the same call. The application sends one request and writes no retry logic for the decline. Code that targets `claude-fable-5-2`, Claude Fable 5.2, should include the parameter by default. A final `stop_reason` of `"refusal"` is still possible and means the whole chain refused. The parameter is rejected by the Batches API, unavailable on Amazon Bedrock, Vertex AI and Microsoft Foundry, and not listed for Claude Platform on AWS.